**Add testers or open the app?**

Getting a Claude Console OAuth app ready for the beta of connector sign-up involves one of two audience tasks. An app set to **Test users only** needs its test users added. An app set to **Limited to your organization** needs opening to other people, at the risk that non-test members are unable to sign in while Anthropic's approval is pending. Which task applies is shown on the **Settings** tab, under **Who can link**.